**Naming a Claude Code session**

A Claude Code session can carry a name that shows on the prompt bar. You can choose the name yourself or let Claude Code derive one from the conversation history. Both go through `/rename [name]`: pass text to set your own, or pass nothing to get a generated one. Non-interactive runs started with `-p` support the command too.